"Chat and Cowork unified" is the switch for the unified Claude experience, which brings Chat and Claude Cowork together on Enterprise plans. It is separate from the setting that turns Claude Cowork on or off, so disabling Cowork leaves the unified experience on. With Cowork off, Claude can still run code and work with files from a chat when three settings are on: "Chat and Cowork unified", "Chat", and "Cloud code execution and file creation". The unified experience is not yet available to organizations with zero data retention, the HIPAA-ready configuration, or customer-managed encryption keys.